The ip-legal `/clearance` skill (Anthropic's claude-for-legal repository) reads `## Available integrations` in the practice profile, `~/.claude/plugins/config/claude-for-legal/ip-legal/CLAUDE.md`, to choose its searches. With a trademark search connector (Solve Intelligence, Descrybe, or any MCP exposing TM-registry search), Claude runs a preliminary search across the relevant classes and jurisdictions, noting the date and scope: which registries, which classes, exact-match vs. fuzzy, design search or not. With a legal research connector (CourtListener, for case law and TTAB decisions), it sweeps for reported disputes involving the mark or a close variant. Every result is attributed to its source.